**First ever run of our Compliance API Security posture check: `oauth_conditional_access` shows an attestation in `review_due`, and we've stored no events for it. What happens today, and what happens tomorrow if nothing changes?**

Today it lands in row 10 of the decision table, an attestation present with no stored activity, and the verdict is Look into. Since this is your first run for the organization, store a placeholder (a stand-in for the missing activity) at once, with no review.

On run 2, compare that placeholder with the same response. The placeholder reads as an `attested` activity at the entry's `attested_at`, and the `state` is `review_due`, so the control now fits row 5, with the verdict Expected. Act once on `review_due`.